**Widget is blank in my Code session. Why?**

Network access is one possible cause. In Claude Desktop on 3P (19.9903.0 or later), an MCP App widget from a server that Claude Code connects itself can load only from public websites that the widget names and that `allowedEgressHosts` allows. If it depends on any other host, it can stay blank.

Leaving `allowedEgressHosts` unset gives different results depending on the setup. Wherever the unset key turns on the sandbox, the widget loads from no website. On a device that has only the local configuration file, the widget loads from every public website it names.